After the unified HIPAA configuration was applied to her clinic group's Claude Enterprise organization, Priya, the security administrator, found the **Scheduled tasks** toggle on. She wondered whether old recurring jobs, set up months ago and forgotten, were still running in the cloud.

The cleanup belongs to the developers. With the toggle on, Priya asks them right away to review their cloud scheduled tasks and to pause or delete any that they no longer want, because each developer sees only their own tasks.

Two conditions affect the timing. The tasks are visible to a developer only while the **Scheduled tasks** toggle is on, so the review can't happen with it off. On the web, the task list also needs **Cloud sessions** turned on. The toggle is at **Organization settings > Capabilities > Automation**.